Mechanics talk to a car-diagnostics assistant for an entire shift, and the developer has two ideas: shrink the history automatically when it gets large, and add a "tidy up now" button that asks the API for a summary immediately. The app runs on Claude Platform on AWS and uses message threads, the beta (header `message-threads-2026-08-12`) that stores conversations on the server.

The automatic idea matches compaction at a token threshold, where the API writes the summary once the conversation reaches a set token count. A thread accepts one form of the `compact_20260112` edit for this, on the Claude API, Claude Platform on AWS, and Claude in Microsoft Foundry.

Compaction on demand is not available with threads, so the button can't rely on it. The button can instead have the app's code write a summary and send it in a new create request with `system` and `tools`.